Sam's company slide says "large revenue" and one corner looks thin. The fsi-strip-profile skill in the investment-banking plugin of Anthropic's anthropics/financial-services repository lists ways to pack information into a strip profile, a pitch-book company profile. Combine related facts, as in "HQ: Austin, TX; Founded: 2003; 140K employees". Always include numbers: "$50B revenue", not "large revenue". Add context, like "EBITDA margin: 25% (vs. 18% industry avg)". Include year-over-year changes, "Revenue: $125M (+28% YoY)", and percentages, "Enterprise: 62% of revenue". For a sparse quadrant, the skill suggests adding segment breakdowns with %, geographic revenue splits, customer concentration (the share held by the top 10), recent contract wins with dollar values, guidance versus consensus, or insider ownership %. Sam can replace his vague phrase with a figure and fill the thin corner from that list.